# Design Note: Tool Use with the Anthropic C# SDK

A C# service will give Claude tools, meaning functions that the model can ask the application to run. A tool execution loop is the cycle of receiving such a request, running the tool and returning the result. The Anthropic C# SDK allows two designs for it.

**Option A: write the loop by hand on the non-beta path.** Calls go through `client.Messages.*`, and the relevant types are in `Anthropic.Models.Messages`. Tool definitions use the `Tool*` classes, tool calls are represented by `ToolUseBlock`, and results by `ToolResultBlockParam`. The same namespace supplies `MessageCreateParams`, `Model`, `Speed`, `ContentBlock`, `TextBlock`, `UserMessageParam` and `AssistantMessageParam`.

**Option B: let the SDK run the loop.** `BetaToolRunner` executes tool loops automatically. It's a beta helper, and it's imported from the namespace for beta helper utilities:

```csharp
using Anthropic.Helpers.Beta;
```

**Beta types to know about.** The beta endpoint has its own counterparts in `Anthropic.Models.Beta.Messages`. These include the `BetaTool*` classes, `BetaMessage`, `BetaRequestMcpServerUrlDefinition`, and configuration types for context editing and compaction. That namespace also declares its own `MessageCreateParams` and `Speed`, which share their names with the non-beta versions.

**Convention for the team.** Each call site takes its `MessageCreateParams` from the namespace tied to its client path: the non-beta one for `client.Messages.*`, the beta one for `client.Beta.Messages.*`. Option A keeps the loop on non-beta types, and Option B accepts a beta dependency in exchange for automatic execution.